**I want very long outputs from Claude, so my plan is to raise `max_tokens` a lot and just wait for the reply in the Anthropic Python SDK. Any problem with that?**

Yes, a large `max_tokens` value without streaming is a combination to avoid. The risk lies in the network: some networks close connections that have sat idle for a certain period. If that happens while you wait, the request can fail or time out, and you receive no response from Anthropic.

For longer-running requests, consider the streaming Messages API. In the Python SDK, you can stream by passing `stream=True` to `client.messages.create()` or by opening a `with client.messages.stream(...) as stream` block.